A market-analysis agent mixes several kinds of tools, and its developer plans one rule for all of them: whenever something is slow, reply "still working" and fill in the answer afterwards. On the Claude Messages API that pattern is async tools, where a call first gets a `tool_result` with `status: "running"` and a final result later. It applies only to custom tools that the request defines, so the rule needs exceptions.

These calls can't be async:

- a call to a server tool
- a call to a tool of the MCP connector
- a call to the wait tool, which Claude calls when it has nothing to do until a result arrives
- a call that Claude's code made through programmatic tool calling

The agent's own `crawl_prices` tool qualifies when Claude calls it directly. A `wait` call is handled differently: the application leaves it unanswered until a result is ready.